Four clauses redlined and two flagged as outside the company playbook is the result of an Anthropic demo in which Claude, running on "Opus High," marks up a returned MSA (master services agreement). For deposition preparation, another demo reads 187 witness-tagged documents in Everlaw, works out the chronology first, and lays out 19 questions across five topics in Excel. A research demo verifies three citations against CourtListener before drafting a case-law memo. The Claude product overview page presents these as its legal sample tasks.